Details scattered across dozens of email replies, each written in its own way, can be gathered into one ready-to-use spreadsheet. The work involves reaching the information where it lives, handling many unstructured documents at the same time, and picking out particular data points whatever their format. Claude does this through connections to external tools such as email, which give it direct access to the messages it extracts from.